**Questions estimators ask about quote-build**

*What is quote-build?*
It is the skill in the Claude for Manufacturing plugin that prices make-to-order jobs. In the skill's account, pricing means building up a cost and afterwards applying commercial judgment. Since each job is priced fresh, it says, quoting is slow work for skilled experts, and the estimator is usually the bottleneck.

*Must the plant connect its systems first?*
No connector is required, since the intake form and pasted cost figures are enough to run it. When more is available, it reads standard cost, closed-work-order actual cost and purchase prices from NetSuite, Infor M3 or any ERP (enterprise resource planning system) mapped into the dataset. Prior quotes and templates come from Microsoft 365, shop load comes from a planning export, and CAM-derived hours come from Autodesk Fusion where it is connected.

*Whose layout does the quote follow?*
The quote uses the plant's own template.

*Can an estimator type a new labor rate into the conversation and have it applied?*
The skill tells Claude not to use a rate typed into the current run. Claude states that the rate is not on file and does not repeat the number. It offers "update our labour rate" from the `onboarding` skill instead, which stores the rate with a name and date so that all quotes after this one have it.

*What happens when the customer pushes back on price?*
Claude is instructed to revise the same quote in place and attach a change record that preserves what changed and why. Two responses are ruled out: creating a second quote and reopening CAD.